**Q: I only care about a couple of Zoom Video SDK events on Windows. Can my delegate class define just those and leave the other methods out?**

No. With `IZoomVideoSDKDelegate`, the interface that receives the SDK's callbacks, missing pure virtual methods cause a compile error. The Zoom plugin for Claude handles this in its minimal example by writing the methods it needs and implementing all the others as empty:

```cpp
class TestDelegate : public IZoomVideoSDKDelegate {
public:
    void onSessionJoin() override {
        g_joined = true;
    }

    // ... implement all other methods as empty
};
```

Signatures matter too. The plugin's diagnostic checklist warns that a method with the wrong signature fails differently from a missing one: the callback is not called.